A session budget's cap does not freeze spending on work that is already underway in a Claude Managed Agents (beta) session with async tools. Scripts that are open when the cap is reached can carry on, and so can their open calls. Both keep adding to the list cost until they end. The cap also does not override your approval: a call that you allow while the session is at the cap still runs.